Switching to a cheaper model tier is the simplest way to reduce Claude API costs, yet it places a direct limit on how intelligent the product can be. For that reason, the Claude Cookbook guide "Cost Optimization on the Claude API" puts it after caching, token management, agent-loop work and batching. That final step, which looks for the lowest-cost tier that still meets the quality bar, is called model selection and effort.